An engineering director is asked what the developers' coding assistant costs, apart from everything else the company does with Claude. The Claude API's Get Cost By Dimension endpoint has a `products[]` filter that selects product surfaces and defaults to all of them. It accepts `chat`, `chat_cowork_unified`, `claude_code`, `claude_console`, `claude_design`, `claude_in_chrome`, `claude_meetings`, `claude_tag`, `cowork`, `managed_agents_api`, `message_batches_api`, `messages_api`, `office_agent` and `science`. For Claude Code alone, she sends this request:

```http
GET /v1/organizations/analytics/cost?starting_at=2026-09-01T00:00:00Z&ending_at=2026-10-01T00:00:00Z&products[]=claude_code
anthropic-beta: analytics-usage-cost-2026-08-24
```

With no grouping or time bucket, a single row aggregates the range. The call is in beta and works with an Admin API key or an API key with the `read:analytics` scope. Organizations with HIPAA readiness enabled receive a 400 error.